**Managed Agents reaches three platforms, self-hosted sandboxes two**

Managed Agents is a Claude beta that runs on the Claude API, Claude Platform on AWS and Amazon Bedrock. The Bedrock version takes a different SDK client and has fewer features. Self-hosted sandboxes, also in beta, have a narrower reach: they exist on the Claude API and Claude Platform on AWS and do not extend to Bedrock. Google Cloud Vertex AI and Microsoft Foundry support neither feature.